Some companies call Claude on Amazon Bedrock not for their own use but to serve it onward to their customers. Such a company can offer a program that holds retained prompts and responses in customer-controlled storage, following setup steps that apply to the models the program covers. The program is Enterprise Frontier Safeguards (EFS). In its vocabulary the company is a "platform," and the customers it serves are its "end customers."